**Getting the members of one organization**

A roster of names, email addresses, and roles for a single organization comes back from the Claude Compliance API as records like this one, with the earliest joiners first:

```json
{
  "id": "user_01WxYzAbCdEfGhJkMnPqRsTu",
  "full_name": "Priya Sharma",
  "email": "priya@example.com",
  "organization_role": "admin",
  "created_at": "2025-06-01T10:00:00Z"
}
```

Results arrive in pages controlled by the query parameters `limit` (for example, `limit=500`) and `page`. The request is `GET /v1/compliance/organizations/{org_uuid}/users`, named List organization users, and it needs the `read:compliance_user_data` scope.